**The span tree in Claude for M365 telemetry**

The span tree is the set of linked OpenTelemetry spans that Claude for M365 (Claude for Excel, PowerPoint, Word, and Outlook) sends to an organization's custom collector for each user turn. Read in timestamp order, it records every turn's prompt and the tool calls that have an `agent.tool_execution` span. An administrator can use it to reconstruct a user session. This works in both deployment modes: Claude Enterprise organizations, and direct-provider deployments on Amazon Bedrock, Google Cloud Vertex AI, Microsoft Foundry, or an LLM gateway.